Each item in the `data` array of the example List Project Tag Values response, from the Claude Admin API, has five fields: `archived_at`, `created_at`, `project_tag_key_id`, `type` and `value`. The `type` field holds `"project_tag_value"`.

```json
{
  "archived_at": "2019-12-27T18:11:19.117Z",
  "created_at": "2019-12-27T18:11:19.117Z",
  "project_tag_key_id": "project_tag_key_id",
  "type": "project_tag_value",
  "value": "value"
}
```

The endpoint lists the values on a project tag key's list and is in beta for eligible Claude Enterprise organizations.